**We pay for all our customers' Claude usage and rebill them monthly. One customer already has a Claude organization and wants the usage charged there. Possible?**

Yes. Claude Platform has a feature for this called Linked billing, currently in beta on the Claude API. You set up an OAuth app for your product, and the customer approves it one time. That approval creates a connection between two things: the customer's Claude organization and one of your user profiles, which is a record in your own organization that stands for that customer. With the connection in place, your product can bill Claude API requests to the customer's organization. Linked billing is part of Claude Platform OAuth, a Beta Service whose endpoints, parameters and behavior can change and which might not be suitable for production use.